**MCP message types**

The message types of the Model Context Protocol (MCP) are defined in the MCP specification, and an MCP client and MCP server exchange them once they are connected. The main ones come in two request-and-result pairs. `ListToolsRequest`/`ListToolsResult` covers finding out which tools the server provides. `CallToolRequest`/`CallToolResult` covers running one of those tools and receiving what it produced.